Teams that want to know where voice AI goes next, and how to position themselves for it, are offered that topic in an on-demand webinar on claude.com. The same session explains how frontier LLMs (large language models) like Claude and real-time voice infrastructure come together into what its page describes as a "genuinely human interface". Featuring Vapi's Nikhil Gupta and Anthropic's Marius Buleandra, it is titled "Voice and Intelligence: Building the Human Interface for Customer Experience".